Suppose older code finds that Claude Files API responses include an expiry time for temporary files and omit it for the rest. Current Python code behaves otherwise. Using `client.files` with no beta header (SDK 0.124.0 or later), a file uploaded without an expiry reports `None`:

```python
import anthropic
from pathlib import Path

client = anthropic.Anthropic()
doc = client.files.upload(file=Path("notes.pdf"))
print(doc.expires_at is None)
```

The difference traces to the old beta header `files-api-2025-04-14`, under which `expires_at` is returned only if an expiry was set.